**Q: We run Claude Opus 5.5 and return thinking blocks on every request. Once threshold compaction has happened, can we swap the system prompt?**

Expect a 400 error. Anthropic tested this on Claude Opus 5.5 and Claude Fable 5.2: requests that edited the system prompt or `tools` while sending earlier thinking blocks back got the 400 error from the prefix check, which these models run. They got it even as the first request after a compaction at a token threshold, so compaction did not open a window for the edit.

Your setup matches the tested conditions. Leave the system prompt and `tools` as they are, and deliver the change in `messages` where your platform supports that.